**I sell one shirt design in several sizes and colours, and some combinations cost more. Can the Create Listing for Etsy plugin keep all that in a single listing?**

It can, through the `add-options-and-sizes` skill. This skill, part of the Create Listing for Etsy plugin in the Claude marketplace, sets up options such as size, colour or style on an Etsy listing. Each combination of options gets a price and a stock figure, so a large blue shirt can be priced and counted separately from a small white one. The skill is meant for your situation: a seller who wants variations, sizes, colours or different prices within one listing.